# Code review: a Bash script that parses Claude Code's JSON output

The pull request calls Claude Code non-interactively with `claude -p` and uses jq, a command-line JSON processor, to extract fields:

```bash
claude -p "Summarize this project" --output-format json | jq -r '.result' > summary.txt

claude -p "Extract function names from auth.py" \
  --output-format json \
  --json-schema '{"type":"object","properties":{"functions":{"type":"array","items":{"type":"string"}}},"required":["functions"]}' \
| jq '.structured_output' > functions.json
```

The jq filters are correct: `.result` gives the text answer, and `.structured_output` gives the data that conforms to the schema. Three changes are requested.

**1. Test `is_error` before trusting `result`.** As written, `summary.txt` could end up holding an error in place of Claude's answer. When an API error such as a failed sign-in or a rate limit ends the run, `is_error` is `true`. Testing `subtype` wouldn't catch this case, because it still reads `"success"`.

```bash
response=$(claude -p "Summarize this project" --output-format json)
if [ "$(printf '%s' "$response" | jq -r '.is_error')" = "true" ]; then
  echo "Claude run ended with an error" >&2
  exit 1
fi
```

**2. Account for extra turns.** If background work starts another turn, `result` can be just a short follow-up. Claude Code v2.1.353 or later lists Claude's earlier answers in the `earlier_results` array. The filter `jq -r '.earlier_results[]?, .result'` prints those answers and then the last turn's text.

**3. Confirm that `structured_output` exists.** A run can end without valid structured output, for example when Claude declines the request, and the response then omits the field entirely. Capture the second response in a variable as well, and test it with `jq -e 'has("structured_output")'` before writing `functions.json`.